**Ten minutes as the ceiling for one worker call**

Suppose ten agents are reviewing a codebase in parallel and one loses its connection to the Claude API. Without a bound, that stuck call could hold up everything. Anthropic's orchestration mode example, written with the Python SDK, limits the damage to the affected worker by capping each individual request at 600 seconds. The cap covers one call, not the worker's full multi-turn loop. It is applied by passing `timeout=REQUEST_TIMEOUT_SECONDS` to `client.messages.stream` inside the `run_subagent` function.